**Q: What privacy settings does a Claude API Workspace end up with when the create request has no `inference_data_privacy`?**

Three defaults apply when you omit `inference_data_privacy` from a Create Workspace request (`POST /v1/organizations/workspaces`, beta organization API):

- `human_review` is `enabled`, so Anthropic's human review applies to the Workspace.
- `safeguards_storage`, the destination for data that Anthropic's safeguards systems retain, is `internal`.
- `transcripts_storage`, the destination for copies of transcripts and cases, is `internal`, which means no copies are made.

One default differs for an organization with zero data retention: `safeguards_storage` is `none` instead of `internal`. To choose other values, include the parameter and send `efs-2026-10-01` in the `anthropic-beta` header.